The engineering lead of a translation service wants one number: what share of yesterday's Claude requests reached Anthropic without a customer label?

The label is a user profile ID, which attributes a request to one end customer. On the Claude API and Claude Models on Google Cloud (Anthropic managed), a usage report measures what Anthropic received. It comes from the usage endpoint of the Usage and Cost Analytics API, which is in beta and requires its own beta header and credentials. The call uses these parameters:

```text
group_by[]=user_profile_id
limit=1000
```

It omits `time_bucket_width` and covers a short, recent range, such as one day. Each profile with usage gets a row, and one more row, with `user_profile_id` equal to `null`, covers usage that named no profile. After paging through the whole report, the lead compares that row's `requests` with the total across all rows.